External Keys and Workspaces in anthropic-sdk-python, Anthropic's Python SDK, started carrying a user profile identifier, `user_profile_id`, on 2026-11-02 with release 2.4.0. Before that, on 2026-10-21, release 2.1.0 had given profiles an enforcement status, enforcement actions and a filter. The underlying resource, User Profiles, reached general availability on 2026-10-20 in version 1.16.0.